When each chunk should be situated using only part of its document, two Python slices select that part: one takes the opening chunks, the other takes those just before position `i`.

```python
for i, chunk in enumerate(chunks):
    context_parts = []
    context_parts.extend(chunks[:min(num_start_chunks, len(chunks))])
    context_parts.extend(chunks[max(0, i - num_prev_chunks):i])
    context = "\n".join(context_parts)
    contextualized_chunk = add_context(chunk, context)
    retriever.add_document({"content": contextualized_chunk})
```

The example function `add_context` has Claude write a context snippet and returns it ahead of the chunk text, and `retriever.add_document` stores the result under the `"content"` key. This pattern is contextual retrieval with reduced context, as implemented in the Claude Academy course "Claude with Amazon Bedrock".